In two situations, a platform verifying Enterprise Frontier Safeguards (EFS) on Claude Platform skips the bucket-watching method of waiting for new `slab/` or `safeguards-data/slab/` objects. If the bucket is the customer's own, verification happens through the check for a linked workspace. If the bucket is the platform's but data from some other workspace is already flowing into it, the procedure to follow is "Check your setup" in the EFS setup guide.